**Writing exercise: three drafts of a summary paragraph**

After each scored round of the `/claude-api hillclimb` loop, which tunes a Claude-powered app against a fixed eval, the model writes one short paragraph in `narrative.md`. Suppose the history is this illustrative one. The baseline scored 0.62 on test at 19.8 s/turn. Round 1 added a "when-to-search rule". Round 2 set `effort=medium`.

**Draft A:** "Round 2 scored 0.68 on test." This reports the newest round only. The paragraph must account for every harness change made so far, so it is prepared from every rationale in `vN/change.md` and every result in `vN/summary.json`, where `vN/` is a variant's directory.

**Draft B:** "Test scores were 0.62, 0.70 and 0.68. Round 1 is ahead." All rounds appear, but the reader learns nothing about the cause. The paragraph has to explain the lead through the changes.

**Draft C:** "Round 1 is winning: its when-to-search rule raised test from 0.62 to 0.70, at the price of 4.2 tool calls (1.4×) and $2.97 per run (1.1×). Round 2's `effort=medium` scored slightly lower at 0.68, but cut s/turn to 11.2, output to 310 tokens (0.6×) and cost to $1.40 per run (0.5×)."

Draft C meets both requirements. It names a winner, covers each change, and ties every effect to the edit behind it. A sentence about a project scored on recall and precision can have the same shape: "v4 has the best recall, but v3's prompt tightening traded a little recall for precision and nets the higher overall score".